Sailors ask a marina's weather-briefing assistant questions all afternoon. Now and then the app must tell Claude something that matters for a single answer, such as a gale warning that should lead the next reply. The developer wants that note to apply once and stop adding to the token bill afterward.

The Claude Messages API offers turn-scoped system messages for this. A mid-conversation message with `role: "system"` becomes turn-scoped when its `clear_at` field is `"next_user_message"`. The model receives the text for one turn, and after that the message stays in the history at no token cost.

```json
{
  "role": "system",
  "clear_at": "next_user_message",
  "content": "A gale warning was just issued: mention it first in this reply."
}
```

The feature is in beta and requires the `mid-conversation-system-clear-at-2026-08-21` beta header. The content must be text only, and later requests should resend the message verbatim.